# The life of one retried request in the Anthropic Rust SDK

Follow a single `client.messages().create(params).await` call through the beta Anthropic Rust SDK, with the client left at its default settings.

**Attempt 1 gets a 429 Too Many Requests.** That status is on the SDK's retry list, along with connection errors, timeouts, 408 Request Timeout, 409 Conflict and 5xx server errors. The response includes a `retry-after` header, so the SDK waits as long as it says.

**Attempt 2 gets a 500.** This response has no `retry-after`, so the wait is a short exponential backoff.

**Attempt 3 is the last.** The default allows two retries, which makes three attempts. If this one fails too, the call returns its error.

Several things could have changed the story:

- **An `x-should-retry` header.** Its value is `true` or `false`, and the SDK follows it instead of the status. With `false` on the 500, there would have been no third attempt.
- **A different method.** Some create methods, such as `client.messages().batches().create()`, retry only after a 429 or when the SDK can't connect. This rule avoids duplicate resources, and under it the 500 status wouldn't have earned a retry.
- **A different count.** `max_retries()` sets it, either for one request or as the client's default, and `0` disables retries:

```rust
// One request:
let message = client.messages().create(params).max_retries(5).await?;
// Default for all requests:
let client = ClientBuilder::from_env().max_retries(0).build()?;
```

- **A caller that gives up.** A request that hasn't finished is cancelled when the code drops it, which holds for streams as well.